**Customers upload a transcript and press Summarize. Does handing Claude their own content count as giving it instructions?**

For classifying a Claude offering as promptable or non-promptable, it doesn't, as long as you alone write the instructions. The first classification question is whether your customers (end customers) can tell Claude what to do in their own words.

- **Limited instructions:** they click a button, pick an option, or supply content, and only you write the instructions. Your flow belongs here if your product enforces that limit.
- **Open-ended instructions:** they can type their own requests. That remains so even when your product adds a system prompt.

Adding a custom instructions field or a chat box next to the Summarize button means you need to classify the offering again before making the change.